An archived Claude Platform workspace goes on displaying the `uprof_` ID of a user profile that has since been deleted, and nothing you do clears its `user_profile_id` field. Getting to that point means archiving each workspace attached to the profile and then issuing the delete from an unarchived workspace. A `400` at this stage comes with a message to follow, possibly naming how long to wait before resending `DELETE /v1/user_profiles/{id}`.